**Keeping Claude Code prompts from being stored after a response**

Qualified accounts on Claude for Enterprise have access to an arrangement under which prompts and model responses from Claude Code sessions aren't kept by Anthropic once the response has been returned. The arrangement isn't absolute, since storage still happens where legal compliance or combating misuse requires it. Its name is Zero Data Retention, abbreviated ZDR.